**Briefing for Agent Builders: Anthropic's Open Source Sandbox Runtime**

**What was released.** On October 8, 2025, Anthropic introduced a sandbox runtime as an open source research preview. A sandbox here means a set of boundaries, fixed in advance, within which an agent can operate. With the runtime, developers specify exactly which directories and which network hosts their agent can access, and they avoid the overhead of spinning up and managing a container.

**What it can wrap.** The runtime is not limited to Claude Code. Anthropic says it can be used to sandbox arbitrary processes, agents and MCP servers.

**How restrictions are enforced.** Claude Code's bash sandbox shows the approach in use. Anthropic built it on OS-level primitives such as Linux bubblewrap and macOS seatbelt. The restrictions reach past Claude Code's own direct interactions to every script, program or subprocess spawned by a command.

**A design rule to keep.** Anthropic holds that effective sandboxing needs both filesystem isolation and network isolation. Leave out network isolation, and a compromised agent could exfiltrate sensitive files like SSH keys. Leave out filesystem isolation, and a compromised agent could easily escape the sandbox and gain network access.

**Why it is open.** Anthropic's stated reason for open sourcing the sandboxing code was to make it easier for other teams to build safer agents. The company also said it believes other AI companies should consider adopting the technology for their own agents in order to enhance those agents' security posture, and it invited people building agents to consider integrating the code into their work.